Breakout rooms and media file playback are among the extras in Zoom's pre-built video chat UI that need no paid plan. The breakout rooms button is the `subsession` component and media playback is `playback`. Inviting via link (`invite`), theme color selection (`theme`), a session feedback form (`feedback`) and Zoom Probe SDK troubleshooting (`troubleshoot`) have the same status. The Zoom plugin in Anthropic's knowledge-work-plugins repository lists these six as Video SDK UI Toolkit components toggled through `featuresOptions`.